The prompt attacks filter in an Amazon Bedrock guardrail needs prompts to be wrapped in input tags. A Claude apps gateway can add those tags on its Bedrock upstreams, a capability that shipped with Claude Code 2.1.316 on October 31, 2026. The option that does it is `guardrail.input_tagging`, and choosing `all_messages_and_system` extends the tagging to the system prompt.